# Onboarding note for a developer joining the security server team

Welcome. Our organization is on Claude Enterprise, and the service you will maintain is the AI security server behind Inference hooks. An organization or its security vendor can operate this HTTPS service, and here we run it ourselves. Its job is to judge governed prompts before inference, so that the security and compliance teams' data policies are enforced inline. Anthropic waits for our answer, and whatever we deny never reaches the model.

**What arrives.** Anthropic makes an HTTPS `POST` to the endpoint configured for our organization, with the conversation transcript in the body. Requests are signed according to the Standard Webhooks specification once an organization generates its signing secret. That signature is how we verify that a request came from Anthropic.

**What we send back.** We reply with a small JSON verdict inside the configured verdict timeout, which is 5 seconds by default. Allowing is this short:

```json
{"action": "allow"}
```

**What a denial looks like.** The request is rejected and the user reads a blocked-by-policy message. Our `deny_reason` text for that request comes first, so write it for the person at the keyboard. The administrators' standing message follows it, or a built-in default pointing to the administrators if they have configured none. The denial also lands in the organization's Activity Feed.

**Where we sit in tool flows.** Picture a Cowork user asking for tomorrow's calendar through an O365 MCP connector. We are consulted on the prompt, on the tool call if **Validate tool calls** is on, and on the tool result, and the flow holds until we answer each time. Claude's final response to the application is not hooked today.